Two imagined readers set the target for a finished proof in Anthropic's math-olympiad skill: a professor who skims only the step names and nods, and a strong grad student able to reconstruct every suppressed detail. To serve them, each step carries a number and a name, for example "Step 3: Fourier inversion and translation invariance.", and each reduction is announced with wording like "We are reduced to showing that…". These instructions close the skill's Presentation Pass Prompt, the text given to the fresh subagent that rewrites a verified proof.